A front-end engineer at an online bookshop builds everything from React components and would like to make the shop's newsletters the same way. His marketing colleague also wants to edit messages visually inside the admin app. Both requests fall under `react-email`, a skill in the Resend plugin listed in the Claude plugin marketplace. According to its description, the skill is for building HTML email templates with React components, for adding a visual email editor to an application using the React Email visual editor, and for rendering emails to HTML. His component-based newsletter is the first use, her editing screen is the second, and producing the final HTML is the third. The skill comes with the Resend plugin, which he adds to Claude from the plugin's marketplace page.